Code review on a PHP archive-cataloguing tool turns up two habits. To switch on pre-release Claude API features, the author writes the opt-in header by hand. When listing message batches, the author also sets the page size twice, once as an argument and once among the extra query values.

The Anthropic PHP SDK has a rule for each. Betas go in the `betas` parameter of a beta method, instead of an `anthropic-beta` header placed in `extraHeaders`, the `RequestOptions::with()` option for additional headers.

Each query parameter belongs in one place only: either as a documented parameter or in `extraQueryParams`, the option for additional query values. Since `limit` is a named argument of the beta batch list method, the duplicate can go:

```php
$client = new Client();

// limit is set here and not repeated in extraQueryParams
$page = $client->beta->messages->batches->list(limit: 20);
```